**Q:** I'd like usage for cost code CC-4410 without that code landing in request logs. Going through the SDK hides it, right?

**A:** It doesn't. The usual filter in the Usage and Cost Analytics API (beta header `analytics-usage-cost-2026-08-24`) is this:

```
tags[claude_project][cost_code][]=CC-4410
```

It returns only usage with that project tag value, but the key and the value are both part of the URL, so they can appear in request logs. The SDK and the `ant` CLI put the same form in the URL. To keep `CC-4410` out, group by the tag and pick out the rows for that value in your code:

```
group_by[]=tags.claude_project[cost_code]
```

The key `cost_code` still appears in the URL this way, and the request must stay within the limits on grouping by project tag.